**I've built routers for years, but I'd like to see what a single loop looks like in code. Does the single agent loop kit have one I can crib from?**

Look at `reference_loop/loop.py` in Anthropic's single agent loop kit (anthropics/single-agent-loop-kit on GitHub). It is a small single agent loop meant to be read and copied from. It includes parallel tool batches, skills on demand, tool search, budgets, a write gate and an optional verifier. The README also suggests it as the starting read for people with no subagents yet. The kit as a whole is a reference implementation that is not maintained and does not accept contributions.